**Q: Where should intent.md files live? Separate repo?**

A: Usually not, according to Anthropic's AI-native SDLC playbook. An intent.md is the markdown proto-spec that records an idea at the start of development, and for a single product the playbook says the simplest home is an `intent/` folder in the product repo. That placement keeps the chain of artifacts next to the code derived from it. A dedicated intent repo adds overhead, which the playbook considers worthwhile only when intent spans many repositories. In a monorepo, the home is a directory.